A URL with what looks like an API key or password in it is off limits to Claude unless the same credential is present in the system prompt or in a user message's text. A credential seen only in a tool result, for example, does not meet that condition. This limit belongs to the Claude Platform web fetch tool and helps minimize exfiltration risk.